**`low` effort on Claude Opus 5 for tau2-bench retail**

Setting effort to `low` on Claude Opus 5, down from the default level, was the first step kept in Anthropic's first tau2-bench retail search with the Claude API skill's `hillclimb` command. Cost per task fell 17%, from $0.142 USD to $0.119 USD. The pass rate was 77.8% on a three-run confirm after the search, against 76.0% at the start. Usage data backed the predicted mechanism, with output tokens down 34% and calls flat.